Jumping from one spot in a generated Word file to another takes two pieces in the `docx` library: a marked destination and a link that names it. The DOCX Library Tutorial shipped with the resume-generator demo (anthropics/claude-agent-sdk-demos) marks the destination with a bookmark on the target Paragraph:

```javascript
new Paragraph({
  children: [new TextRun("Section Content")],
  bookmark: { id: "section1", name: "section1" }
})
```

The clickable text, placed in another Paragraph's children, then repeats that value as the `anchor` of an `InternalHyperlink`:

```javascript
new InternalHyperlink({
  children: [new TextRun({ text: "Go to Section", style: "Hyperlink" })],
  anchor: "section1"
})
```